**Scope of the `mcp-client-*` header requirement for MCP tunnels**

The `mcp-client-*` beta headers (`mcp-client-2026-11-21`, `mcp-client-2026-09-15` and `mcp-client-2025-11-20`) are listed as required for MCP tunnels on Claude Platform against one API only, the Messages API. MCP tunnels are a research preview feature for calling private Model Context Protocol (MCP) servers. Claude Managed Agents supports them as well, but it is not named alongside these headers in the list of required beta headers.